`.claude-plugin/marketplace.json` is the file in which a repository defines a Claude Code plugin marketplace. A marketplace is a catalog of plugins, and this file is the catalog itself. Opening it on GitHub therefore shows what the marketplace lists. For Anthropic's official marketplace, open the file in the `anthropics/claude-plugins-official` repository.